Different stages of a sell-side M&A process call for different letters. Outlining the process and the indication of interest (IOI) requirements falls to an initial process letter, which accompanies the teaser or Confidential Information Memorandum (CIM). Specific first-round requirements go in IOI instructions. Binding offers after diligence are governed by a second round or final bid letter, while in-person management presentations are arranged through a management meeting invitation. These four types are the ones recognized by process-letter, a skill in the Investment Banking plugin that Anthropic publishes in anthropics/financial-services on GitHub.